Whether a `POST` carries an ID decides the AWS IAM action for environments, vaults and memory stores on Claude Platform on AWS. Sent to the bare collection (`/v1/environments`, `/v1/vaults` or `/v1/memory_stores`), it creates an item and needs `CreateEnvironment`, `CreateVault` or `CreateMemoryStore`. Sent to one item, as in `POST /v1/vaults/{id}`, it updates that item and needs `UpdateEnvironment`, `UpdateVault` or `UpdateMemoryStore`. A `GET` on the bare collection lists items under `ListEnvironments`, `ListVaults` or `ListMemoryStores`. Every name takes the `aws-external-anthropic` prefix.